Which numbers should a portfolio manager check first when a holding's results come out? She wants the list settled before the release. The `earnings-preview` skill from Anthropic's anthropics/financial-services repository has Claude build a "what to watch" framework specific to the company, and its financial half covers five items:

- Revenue vs. consensus, both in total and by segment
- EPS (earnings per share) vs. consensus
- Gross, operating and net margins, and whether they are expanding or contracting
- Free cash flow
- Forward guidance vs. consensus

Three of the five are comparisons with consensus estimates, which Claude pulls by web search in the skill's earlier context-gathering step. The framework also has a second half of sector-specific operational metrics. In the final one-page preview, the key metrics to watch appear ranked by importance.